**A workspace download cut off by a dropped connection**

Marisol, a field geologist, lost her hotel Wi-Fi during first use of Claude Desktop on third-party (3P). Now the app shows **Couldn't download Claude's workspace**, and she is about to ask IT for a reinstall.

The workspace is the virtual machine (VM) bundle that Claude Desktop downloads from `downloads.claude.ai` whenever a device lacks the version the app needs. If the earlier attempt was only interrupted, another attempt is enough. Marisol can start or open a task, or click **Retry** on that message.

Restarting can also work. If the Claude tab is on, the app tries the workspace download after a restart, unless `disableAutoUpdates` is `true`. Where her administrator has set that key to `true`, she should use **Retry** or a task instead. If the same message returns on every attempt, the usual cause is a proxy, secure web gateway, or web filter.